Port 443 matters when giving Claude a key or password for a service through Claude Tag. If one of the organization's Bundles, whichever it is, has a block entry that refuses the service's host on that port, the new credential can't be added. The attempt through the beta Claude Tag API (Claude Enterprise organizations only) fails with `credential_host_restricted`. Listing each Bundle's domain entries shows where the block is.